Both `setup init` and `setup renew-cert` accept `--output`, which names the destination in one of two forms: `dir:/path` or `k8s-secret:NAME`. These commands belong to the MCP tunnels setup component on Claude Platform, currently a research preview. The default, `k8s-secret:mcp-tunnel`, applies only when the command auto-detects that it is running in a Kubernetes pod; anywhere else the flag is required. The Helm chart sets it to `k8s-secret:<release>`.

```bash
docker compose run --rm setup renew-cert --output=dir:/path
```